No empty follow-ups: a second message to a prospect should carry something new rather than merely say "following up". In one fictional sample, the new material is benchmark data, three findings drawn from a freshly published report. The rule at work is stated as "Add new value each touch", and it is the key principle annotated on the follow-up email example in before-after-examples.md, a reference file of the Brand Voice plugin that Tribe AI made for Claude Cowork.